The simulations for a new robot gripper haven't been run yet, but a team lead wants an early comparison of the concepts for Friday. All he has is a sheet of criteria, weights, options and the scores his engineers assigned from experience.

The trade-study-report skill in the Claude for Manufacturing plugin can work from that sheet, the trade study matrix, alone. When there are no analysis results yet, Claude still produces the scored comparison and clearly marks it as judgment-based, not analysis-based. The label runs throughout, so every score reads as judgment and none is presented as the product of analysis. The skill does not run analysis itself. It only reads scores that already exist, and engineering judgment stated plainly as judgment is one accepted kind.